**Why some page elements are missing from a co-browsing session**

If a customer's page relies on Web Components, Shadow DOM, WebGL content or HTML5 Canvas elements, those parts are not synchronized to the agent during co-browsing. The same holds for audio and video elements and for a PDF rendered with Canvas. This is a known limitation of the Zoom Cobrowse SDK, recorded in the `zoom-cobrowse-sdk` skill that ships with the Zoom plugin for Claude in the anthropics/knowledge-work-plugins repository.